Where does the opt-in string go? A developer calling Claude Sonnet 5.6 through Amazon Bedrock (bedrock-runtime) for a pharmacy stock-reordering bot wants store managers to see a note at each step, and has been trying to attach the beta as a header.

On bedrock-runtime it belongs in the request body. Progress updates, the notes Claude writes between tool calls, are in beta there, and the beta is sent in the `anthropic_beta` array. The relevant fields are:

```json
{
  "anthropic_beta": ["thinking-display-updates-2026-08-18"],
  "thinking": {"type": "adaptive", "display": "updates"}
}
```

Claude Sonnet 5.6 is covered. The full bedrock-runtime list has nine models: Claude Fable 5.2, Claude Mythos 5.2, Claude Fable 5.1, Claude Mythos 5.1, Claude Fable 5, Claude Opus 5.6, Claude Opus 5.5, Claude Sonnet 5.6 and Claude Sonnet 5.5. Each request needs the beta.